**Q: Can an agent just add its own entry to the deviation log in the Claude Code Migration Kit whenever it departs from the process mid-batch?**

No. The deviation log in the kit's `RULEBOOK.md` template, which records each departure from the documented process such as a skipped pass or a waived check, is written at gates, either by the human or with the human's sign-off. An agent cannot record and approve a departure alone. The template states the principle behind this as "A deviation nobody logged is a deviation nobody approved." For a sense of what an entry covers, it points to Run 1's skipped review pass, which it calls the model entry. Each entry also names who sanctioned the deviation.